Adding a member to a Claude Enterprise group edits a shared object, because groups belong to the parent organization and its linked organizations use them in common. Reading a group's membership likewise looks at parent-level data. On an Enterprise Admin API key, the scopes that act on these shared groups are `write:rbac_groups` for changes and `read:rbac_groups` for reads.